`docker compose up --build -d`, run in the old Compose directory, starts the old stack in a redeploy of self-hosted Claude Managed Agents and waits until the server is ready. Before running it, go to the new Compose directory and stop the sandboxes and then the rest of the stack:

```bash
docker compose stop sandbox
docker compose down
```

The old directory is the one where the stack ran before the upgrade.